An agent that uses Anthropic's pre-built Claude Agent tools, works with GitHub through MCP and also calls a custom tool on the client side touches two fields in Claude Managed Agents. The connection to the GitHub MCP server is one entry in `mcp_servers`. Everything that is a tool goes into a single list instead: `agent_toolset_20260401` for the pre-built set, `mcp_toolset` for the MCP tools, and the custom client-side tool. That shared list is the `tools` array passed to `agents.create()`.